A market-research tool was moved to Claude Opus 4.6, and simple questions about a competitor's pricing now set off long investigations. The model reads background material and follows side topics nobody asked about. The system prompt still contains a paragraph, written for an older model, urging it to dig deep and leave no stone unturned.

Compared with earlier models, Claude Opus 4.6 explores more before it gets to the answer, and the tendency is strongest at higher settings of the `effort` parameter. The early groundwork frequently pays off in a better final result. It also means the model may collect a great deal of context or chase several research threads with no prompting at all.

The developer should revisit the old paragraph. Guidance that once encouraged thoroughness needs tuning for Claude Opus 4.6, since the model already leans that way.